`mcp_server_name_invalid` was added to the Anthropic Go SDK's API error codes in version 2.22.0 on 2026-12-14. Version 2.25.0 (2026-12-18) followed with three more: `organization_mcp_servers_disabled`, `organization_media_urls_disabled` and `schema_compilation_rate_limit_exceeded`. Then version 2.26.0, dated 2026-12-21, gave message creation an additional error code named `cmek_not_approved`.